A customer-managed key turns off or changes some Claude features, and with some models structured outputs is among them. This matters for a non-promptable offering, one with limits that the product enforces, because structured outputs is a way to have Claude return lookup values instead of free text. If you use such a key, check what it turns off or changes before depending on structured outputs as your output guardrail.